**Q: I heard Anthropic's Partner Marketing team cut trade show costs by 40%. Is that accurate?**

Not quite: the 40% reduction was in time, specifically the time spent on trade show prep. Anthropic's January 26, 2026 article on how its marketers build with Claude reported that the Partner Marketing team built self-serve event enablement for Sales, and that this reduced time spent on trade show prep by 40%. The figure comes from Anthropic's own report on its teams. It appeared in a list that also covered the company's Influencer, Customer, Digital and Product Marketing teams and the results each had found.